**`scripts/orchestrate.py`**

`scripts/orchestrate.py` in the Claude for Legal repository (`anthropics/claude-for-legal`) is a reference event loop. It routes `handoff_request` events between agents through the user's own orchestration layer. The README pairs it with a caution: subagent delegation, named `callable_agents`, is a Research Preview capability and supports a single delegation level. Security tier and handoff guidance are found in the per-agent READMEs.